A presentation designer at a brokerage is asked to draw one chart that shows every valuation estimate next to today's share price. The Task 3 workflow of the initiating-coverage skill in anthropics/financial-services specifies this chart, called the valuation football field.

Each method appears as a horizontal bar running from its low to its high price per share. The bar for discounted cash flow (DCF) is blue, trading comps are green and precedent transactions are orange. Two vertical lines cross the bars: a red dashed line at the current price and a black solid line at the price target.

In the workflow's made-up example, the blue bar spans $42 to $51, the green $64 to $78 and the orange $70 to $88. The current price is $42, the weighted-average target is $59, and the overall range is $42 to $88.